**The second meaning of `finish_reason: "length"` after Claude 5.5**

`finish_reason: "length"` can mean that JSON was cut short or is absent when a `response_format` request goes through the Claude API's OpenAI SDK compatibility layer. On models later than Claude 5.5 it has an additional possible meaning: the response doesn't match the schema. Code running on those models therefore cannot assume truncation from this value alone. If a resend with higher `max_tokens` or `max_completion_tokens` ends identically, check that prompt and schema ask for the same keys and values.